When an edit to `hooks/hooks.json` seems to do nothing in a running Claude Code session, the remedy is a restart: exit and run `claude` again. The same holds for a new hook script or a modified hook command or prompt, none of which takes effect mid-session. The plugin-dev hook-development skill attributes this limitation to the hook lifecycle, in which hooks (event-driven automations) load at session start and cannot be hot-swapped.